**Q: My understanding is that Claude can pull EEOC numbers out of Greenhouse through the connector. True?**

True. EEOC data is among the items that the official Greenhouse MCP server lets Claude pull for reporting, according to the connector's listing in the Claude marketplace. The listing files this under "Reporting and compliance," where it also names demographic data, AI opt-out statuses and rejection details. The verb it uses for this whole group is "pull," and the stated purpose is reporting. The server itself is the connection between Claude and a Greenhouse recruiting workspace, and it takes requests in plain language.